**How the upgraded stack locates existing volumes**

After a Docker Compose upgrade, self-hosted Claude Managed Agents finds its existing data through database and volume names recorded in `.env`. To record them, leave the old stack up, change to the directory containing its `docker-compose.yml`, fill in the archive's directory and its name minus `.tar.gz`, and run:

```bash
releases="<directory>"
tar -xzf "$releases/<archive>.tar.gz" -C "$releases" &&
sh "$releases/<archive>/compose/keep-names.sh" && cp .env compose.config.yaml "$releases/<archive>/compose/"
```

Should a command fail, fix the error first and edit the new files only afterward. The script that saves the names is `keep-names.sh`.